`enableAllProjectMcpServers`, the Claude Code Boolean that approves all MCP servers in project `.mcp.json` files, resolves conflicting values differently depending on folder trust. In a trusted folder, a `false` in a higher-precedence settings file overrides a `true` in a lower-precedence one. In a folder whose trust dialog you haven't accepted, a `true` in any file that Claude Code honors there is enough to approve the servers.